An escape-room chain wants Claude to check room availability through an MCP server running in its Kubernetes cluster. The lone developer must decide who handles the credentials: the cluster or herself.

The Anthropic Helm chart for MCP tunnels on Claude Platform (research preview, access on request) supports both answers. With programmatic access, the recommended mode, a setup component authenticates through Workload Identity Federation, fetches the tunnel token, generates a CA and registers it with Anthropic. It needs a federation rule scoped to `workspace:manage_tunnels`. If she would rather not set up Workload Identity Federation, she switches the component off and provides the tunnel token and certificates herself as Kubernetes Secrets:

```yaml
setup:
  enabled: false
```

In that manual mode she also starts from a tunnel created in the Claude Console instead of letting the chart create one.